**Q: When the `/demand-received` triage rates a demand "weak," I've been treating that as a routing aid rather than a merit opinion. Is that how it's meant to be read?**

Yes. The triage template of the `/demand-received` skill, in Anthropic's claude-for-legal litigation-legal plugin, is headed "READ FOR TRIAGE, NOT OPINION." It describes itself as an intake scan and options analysis, not a legal merit opinion, and says every merit call belongs to counsel. The rating (substantial / debatable / weak / frivolous) carries an `[SME VERIFY]` flag asking counsel to confirm before relying on it, and the A/B/C/D response recommendation carries one asking counsel to confirm before executing. Each authority the demand cites is flagged inline too:

```
[SME VERIFY: applicability / currency / jurisdiction]
```